When a cloud bill jumps, a billing summary does not reveal whether a feature launch or a surge of customers was responsible, and billing summaries are all that traditional FinOps (cloud cost management) tools show. Meanwhile, companies pay millions for shared Kubernetes clusters, databases and AI workloads without knowing which products, teams or customers are behind the spending. This picture of cloud costs as a black box is how Anthropic's case study of Pelanor, a Claude-powered FinOps platform, frames the problem Pelanor addresses.